On a Friday afternoon, a neuroscience lab manager watches a student lose a key dataset and start redesigning the whole study within the hour. She would like the group to have steadier habits for setbacks.

The third page of the Adversity Playbook, the output of the Adversity Response Planning skill in Anthropic's Bio-Research plugin, sets out four Resilience Rituals:

- **Weekly check-in:** review what went wrong and what was learned.
- **Monthly ensemble review:** update the family of possible projects.
- **Crisis protocol:** when a major setback hits, take 2 days to think before acting.
- **Growth tracking:** document the skills developed through adversity.

The crisis protocol applies to the student at once, since it puts 2 days of thought ahead of any redesign. The manager can schedule the weekly and monthly reviews and start a record of skills gained.